A QA lead at a crossword-hint company wants one streaming test suite for three backends in PHP, TypeScript, and Go. Which refusal scenarios can share the same expected result?

All three use the Claude SDKs' client-side fallback middleware (beta), which retries a beta Create a Message call that stops with `stop_reason: "refusal"` on listed fallback models. For streams, the Python, TypeScript, C#, Go, Java, PHP, and Ruby versions agree on two cases:

1. The refusal carries a credit token. It is retried.
2. The refusal has no token and arrives partway through the output. It is returned to the calling code, so each backend needs its own handling for it.

Tokens depend on the `fallback-credit-2026-07-01` beta, which Go and PHP always send and the others send by default. A tokenless refusal before any output needs separate tests: Python, Go, and PHP retry it, while TypeScript, C#, Java, and Ruby return it.